A paralegal is writing a one-page guide for colleagues about a lease connector that the firm has added to Claude. Scanning its tool list, she notices that several names repeat the same two words, and she wants to set them out correctly.

The connector is CREparser Lease Abstraction, and it has three pairs of validate and show tools:

- lease_validate_abstract and lease_show_abstract
- loi_validate and loi_show
- consent_validate and consent_show

The names echo the three jobs in its Claude marketplace listing: producing a lease abstract (a summary of lease terms), checking a letter of intent (LOI) or term sheet against the signed lease, and running consent sweeps that find which leases need a landlord's consent. The naming pattern differs slightly. The abstract pair puts the verb in the middle, while the LOI and consent pairs put it at the end.